Claude Haiku 5.5 holds the lowest listed rate on the Batch API, the asynchronous service discounted by 50 percent. For prompts up to 100,000 tokens it costs $0.05 per million input tokens and $0.25 per million output tokens. Prompts over 100,000 tokens pay $0.25 and $1.25. Claude Haiku 4.5 is listed with one batch rate, $0.50 input and $2.50 output, which is above either Haiku 5.5 tier.